**Making the local sandbox unavoidable in Claude Code**

Keeping a local Claude Code session contained can be done at two strengths, as Anthropic's November 23, 2026 enterprise security guide lays out. At the stricter strength, called locked because developers cannot alter it, a session may not run without the sandbox and a command may not be retried outside it. Admins get that result by putting `failIfUnavailable` and `allowUnsandboxedCommands: false` in managed settings. The lighter strength, called baseline, simply switches on the operating-system-level isolation of shell commands for every local session, and the setting for it is `sandbox.enabled`.